**`fallbacks` and fallback credit tokens are mutually exclusive**

The `fallbacks` parameter can't appear on a Claude request that also carries a fallback credit token, the value a retry redeems after a refusal in the beta `fallback-credit-2026-07-01`. Setting both on a retry returns a 400 `invalid_request_error`:

```text
fallback_credit_token: cannot be combined with `fallbacks`
```

Removing `fallbacks` from the retry fixes the error.